**Q: We're sketching a pipeline on Claude Managed Agents where data goes in and a report comes out. What moves files in each direction?**

The Files API handles both. On the input side, you use it to upload and manage files that serve as session resources. On the output side, you use it to download whatever the agent wrote to `/mnt/session/outputs/`, so that directory is where your report should be written.

The operations all sit under `/v1/files`: upload (`POST /v1/files`), list (`GET /v1/files?scope_id=...`), get metadata (`GET /v1/files/{id}`), download (`GET /v1/files/{id}/content`) and delete (`DELETE /v1/files/{id}`). SDK methods live in the beta namespace at `client.beta.files`. For your pipeline, upload the data first, then list the session's outputs with `scope_id` and download the report by its ID.